**Which image do Claude's pixel positions refer to?**

*Surely a pixel coordinate is a pixel in the file I uploaded. Can I pass Claude's numbers straight to my cropping code?*

Only when your file already matches what Claude processes. The returned values are positions in the image after Claude resizes it to fit the model's native resolution. On a standard-resolution-tier model, a 1075×1520 upload becomes 924×1307, so an x of 462 corresponds to about 537.5 in your file.

Two approaches give usable numbers. You can resize the image yourself before uploading, so the coordinates map one-to-one onto the copy you hold; this is the most reliable route. Otherwise, rescale what comes back: multiply x by original width over resized width, and y by original height over resized height.